After the developer's server has fetched information from an external API or database, one stage remains. The application passes what it retrieved to Claude, and Claude writes a complete answer using both the question that started the exchange and the newly fetched data. Claude's tool use flow calls this closing stage the final response, and it follows the initial request, tool request, and data retrieval steps.